**Streaming and non-streaming compared: where declined output goes under server-side fallback**

When a model starts an answer and then declines, server-side fallback (beta on the Claude API and on Claude Models on Google Cloud (Anthropic managed), header `server-side-fallback-2026-07-01`) retries the request on another model and returns one response. The text written before the decline has to be accounted for, and the two response modes treat it differently.

| Question | Non-streaming | Streaming |
| --- | --- | --- |
| Is the first attempt billed after declining partway? | Yes | Yes |
| What is particular to this mode? | The response omits the partial output, which is still charged | The first model's text counts in its output tokens and again in the fallback model's input tokens |

The first row is the same in both columns because the billing rule depends on the moment of the decline. An attempt that declines partway through its output is billed without exception.

The second row affects how the numbers look. A non-streaming client pays for words it never received, so the length of the returned message understates the output billed. A streaming client finds the same passage in two entries of `usage.iterations`, the list that records each attempt: as output of the model that wrote it, and as input to the model that took over.

A decline that comes before any output follows another rule. Such an attempt is billed only in the billed categories. Its token counts can't settle the question, because a declined attempt reports them in both the billed and unbilled case. The deciding value is `trigger.category`, found on the `fallback` block that follows the declined attempt.